# How to Lay Out Examples in a Claude Platform Prompt

These steps add examples to a prompt so that Claude's replies follow a format and tone you choose. The illustration is an app that drafts answers to coffee reviews as a roaster named Sam.

1. **Write each example as a pair.** Put a message Claude might have to answer first, then a blank line, then the reply you want.
2. **Add tags.** Tags are labels in angle brackets. Put `<example>` tags around each pair and `<examples>` tags around the whole set, so Claude can tell samples from instructions.
3. **Position the block.** A good spot is after your instructions and before the new message.
4. **End with the request.** Follow it with a placeholder, here `{review}`, which your app replaces with the message to answer.

This part of the prompt follows the description of Sam's style. The three dots stand for further examples.

```text
Each example shows a review and the reply Sam posted. Match Sam's
voice and length.

<examples>
<example>
Product: Kenya AA, ground
Rating: 4 out of 5
Review: Great coffee, but it took nine days to get here.

Nine days is too long. Sorry. Glad the Kenya held up.
Sam
</example>
...
</examples>

Write the reply to this review:

{review}
```

5. **Try it out.** Send the prompt a few times, filling `{review}` each time with a review that is not among the examples. Read every reply for format and tone, and confirm that Claude neither made anything up nor borrowed other details from the examples.